**Briefing: Claude's Reflect recap, announced July 9, 2026**

On July 9, 2026, the Claude changelog published an entry titled "See a monthly recap of how you use Claude." The entry carries a Beta label and is listed under the Claude product for individual accounts. It introduced Reflect, a monthly recap of a person's use of Claude, and announced that users can now set break reminders and quiet hours.

*What the recap reports.* Reflect looks back at the user's time with Claude and covers three kinds of information. The first is the set of topics that took up that time. The second is peak activity, given as both the day and the hour when the user was most active. The third is a few observations about the way the user works with Claude. The changelog's one-line summary puts it this way: "Reflect shows your topics, busiest day, and working patterns, and you can now set break reminders and quiet hours."

*Who had access at the announcement.* The recap was released in beta under three conditions:

- Plan: Free, Pro, Max, or Ultra.
- Surface: the web or Claude Desktop.
- Setting: memory turned on.

A Free user and an Ultra user were therefore both included in the beta, and the memory condition applied to each of them.